**When a Claude Code routine updates an artifact without a prompt**

Whether a routine stops to ask before touching an artifact depends on the artifact and the action. As changed on September 17, 2026 in Claude Code 2.1.275, saving data or republishing the page went ahead unprompted if the user had edit rights. A routine still asked if the artifact was public, if it was being published for the first time, or if it was being deleted. Both kinds of run followed this rule: those on a schedule and those launched with Run now.